A live counter that ticks upward during a thinking block can be built with the Claude Agent SDK for TypeScript on Claude Code v2.1.153 or later. Each frame gives an approximate total for the current block in `estimated_tokens` and the amount it added in `estimated_tokens_delta`, and frames arrive for redacted thinking blocks too. The figures suit a progress indicator and are not final counts. These frames are system messages with the subtype `"thinking_tokens"`, typed as `SDKThinkingTokensMessage`.

```typescript
if (message.type === "system" && message.subtype === "thinking_tokens") {
  console.log(`Thinking: about ${message.estimated_tokens} tokens`);
}
```